**Schema note: columns for a table of Claude Tag events**

We copy Claude Tag events from the Activity Feed into a table with one column for each kind of object. The Claude Tag API is in beta and limited to Claude Enterprise organizations. The column names below are ours, and the field names in code font come from the events.

**Agent (a Slack channel or workspace).** The value starts with `cagt_`. It comes from `agent_id` on `ccr_agent_created`, `ccr_agent_updated`, `ccr_agent_deleted`, and `ccr_agent_slack_binding_created`. On `ccr_agent_proxy_profile_bound` and `ccr_agent_proxy_profile_unbound`, it comes from `scope_id`. This column cannot be joined to Claude Tag API responses, none of which contain the ID. A side table built from binding events maps `agent_id` to `slack_team_id` and `slack_channel_id`, the latter empty for a workspace. An agent has no row there if the feed never recorded its binding event.

**Bundle.** Filled from `profile_id` on `ccr_agent_proxy_` events. It must be nullable, because some replaced secrets are an exception.

**Credential.** The source field depends on the event:

| Event | Field |
| --- | --- |
| `ccr_agent_proxy_credential_created`, `ccr_agent_proxy_credential_updated`, `ccr_agent_proxy_credential_deleted` | `credential_id` |
| `ccr_agent_proxy_credential_rotated` | `credential_id` (after the change) |
| `ccr_agent_proxy_rule_created` or `ccr_agent_proxy_rule_updated`, for a credential | `injected_credential_id` |
| `ccr_agent_proxy_rule_deleted`, for a credential deleted with the API | `cascade_trigger_credential_id` |

**Previous credential.** Used by `ccr_agent_proxy_credential_rotated`, whose `previous_credential_id` holds the `id` from before the change.

**Rule.** Filled from `rule_id`. When a `ccr_agent_proxy_rule_` event concerns a domain entry, the value is that entry's `id`.